A release engineer has a change that didn't go through the usual automation, and the new version hasn't reached the registry. She needs to trigger publication by hand for just one package in the repository.

In anthropics/anthropic-sdk-typescript, the repository of the Anthropic SDK for TypeScript, a manual release to package managers is done by running the `Create releases` GitHub action, whose workflow file is `create-releases.yml`. According to the repository's CONTRIBUTING.md, she runs it manually and gives it the path of the package to publish, for example `.` or `packages/vertex-sdk`. One condition applies: an organization or repository secret has to be set up. With the secret in place, she opens the action at https://www.github.com/anthropics/anthropic-sdk-typescript/actions/workflows/create-releases.yml and runs it with the path she wants. This route is meant for changes not made through the automated release PR pipeline.